Claude Code through Amazon Bedrock, Google Cloud's Agent Platform, or Microsoft Foundry remains available in a Claude Enterprise organization that has the HIPAA configuration applied. These sessions run without the HIPAA configuration and are not covered under Anthropic's Business Associate Agreement (BAA). The reason is that Claude Code (local mode) is covered only when Claude Code connects directly to Anthropic, not through a cloud provider or gateway.